`case-brief`, one of the skills in the Law Student plugin on the Claude marketplace, briefs a case in the student's preferred format. In drill-me mode, one of the plugin's two learning styles alongside explain-to-me, it makes the student state the holding (the court's ruling) first. The skill is meant for use when the user says "brief [case]", "what's the holding in" or "case brief", or when the user pastes a case.